**Browser, mail and password-manager exclusions in srt**

The Windows (alpha) profile read grant of Anthropic Sandbox Runtime (srt) counts browser, mail and password-manager data among its protected paths, which are never granted and are denied to the sandbox group. Covered are the `User Data` directories of Chrome, Edge and Brave in every channel, and of Chromium, Vivaldi and Yandex Browser; Opera's directories; the profile directories of Firefox, SeaMonkey and Thunderbird; `EBWebView` directories under `%LOCALAPPDATA%\<app>` and `%LOCALAPPDATA%\Microsoft\<app>`; and 1Password, Bitwarden, KeePass and KeePassXC.